**Q: Setting up Safety Cases API access looks different depending on where you run Claude. Is any step common to all of them?**

One step is: turn on the Compliance API. The Safety Cases API is a beta part of the Compliance API, so that comes first on Claude Platform, Claude Platform on AWS, and Claude Models on Google Cloud (Anthropic managed) alike. If it's already on, move ahead.

From there, each platform has its own way to authorize the caller:

| Platform | How the caller gets access |
| --- | --- |
| Claude Platform | A Console Admin API key, created while the API is available to the organization |
| Claude Platform on AWS | IAM actions allowed for the calling principal, with AWS credentials |
| Claude Models on Google Cloud (Anthropic managed) | IAM permissions granted to the caller, with Google Cloud credentials |